A legal-research assistant costs too much to run on the Claude API, and the product owner has set one rule: answers must not get worse. The developer assumes that this leaves nothing to change.

Five levers remain, known as free wins because they lower what you pay without lowering output quality:

- Prompt caching
- Input-token hygiene, which includes a prompt audit of prompts, skills and tool descriptions
- Loop hygiene
- Output-token hygiene
- Batch processing

All five fit the owner's rule, so the developer can check the assistant against each: what it sends, how its agent loop is structured, what it generates and which jobs could run as batches. They come before any tradeoff such as effort or model choice. Batch processing carries one caveat: it preserves quality but adds latency, so the developer should track seconds beside dollars if response time also matters.